Moving a customer's traffic off Enterprise Frontier Safeguards (EFS) means that a platform on Claude Platform sends the customer's requests through the workspace without EFS. The requests continue to carry the customer's user profile ID. The destination differs for a customer moving to zero data retention (ZDR): the platform uses the workspace for ZDR traffic, unless the rules for stopping ZDR apply.